**Q: People kept asking for gRPC in MCP. What was holding it back, and how does SEP-1319 relate?**

According to SEP-1319, the Model Context Protocol (MCP) proposal created on 2025-08-08, the main obstacle was the specification's tight coupling to JSON-RPC. The proposal named this its most critical motivation: the coupling was the primary blocker to defining bindings for other transport protocols, and gRPC was a popular community request at the time. Supporting such a transport requires request and response messages defined in a transport-agnostic way, which the inline structure made practically impossible. SEP-1319 separates the data model from the RPC method to pave the way for MCP to evolve across multiple transports. It refactors the specification document and leaves the on-the-wire format as it was.